**"Let Claude work across files" and missing files**

"Let Claude work across files" is the toggle in each Claude for M365 add-in's Settings that turns on working across Excel, PowerPoint, Word, and Outlook. It is one of two things to check when Claude doesn't see a file you have open; the other is whether the Claude add-in is activated in that app. The toggle is per-device, is on by default for Pro and Max plans, and is off by default for Team and Enterprise plans. The feature needs a direct Claude account sign-in.